**The removal check: two jobs**

The removal check in a measured latency search for a Claude API workload takes a chosen result (a configuration with the changes it carries) and switches off one kept change at a time. Its first job is measurement: the movement in seconds, quality and cost per task when that change alone is gone is recorded as the change's share. Its second job is pruning. If taking a change away leaves the thing it targets measurably the same, the change is dropped from the result, since a result carrying fewer changes is better.